**`client.organization().telemetry_destinations().workspaces()` in the Anthropic Rust SDK**

`client.organization().telemetry_destinations().workspaces()` is the Anthropic Rust SDK resource that manages the workspaces of an organization telemetry destination. It has three methods: `add`, `remove` and `list`. For `add` and `remove`, the path carries both `{destination_id}` and `{workspace_id}`, while `list` needs only the destination in its path.

| Method | Endpoint | Returns |
| --- | --- | --- |
| `add(WorkspaceAddParams)` | `POST /v1/organizations/telemetry_destinations/{destination_id}/workspaces/{workspace_id}` | `TelemetryDestinationWorkspace` |
| `remove(WorkspaceRemoveParams)` | `DELETE /v1/organizations/telemetry_destinations/{destination_id}/workspaces/{workspace_id}` | `DeletedTelemetryDestinationWorkspace` |
| `list(WorkspaceListParams)` | `GET /v1/organizations/telemetry_destinations/{destination_id}/workspaces` | `Page<TelemetryDestinationWorkspace>` |